`model` on the advisor tool selects the advisor, while the model that runs the request is called the executor. When the executor is Claude Sonnet 5.5, the Claude API returns HTTP 400 for five advisor choices: Claude Opus 4.8, Claude Opus 4.7, Claude Opus 4.6, Claude Sonnet 5 and Sonnet 4.6.